A corporate controller receives intercompany reconciliations from four entity controllers, and no two look alike. One groups differences his own way, another writes memos in a different style, and her emailed instructions on how to do it are followed unevenly.

Sharing a customized skill in Claude Cowork solves the inconsistency. The /journal-entry skill comes with the Finance plugin as a starting point, and she can edit it with her feedback. Once customized, it carries her match logic, her FX policy and her JE (journal entry) template. She then shares it with her teammates, so that every entity controller runs the same recon, with the same buckets for sorting differences and the same memo format. If her buckets are timing, rounding and true breaks, those are the groups each controller's workbook uses.